`@modelcontextprotocol/sdk/server/auth` ships three helpers for MCP server authentication. `mcpAuthRouter()` is an Express router for the full OAuth authorization server surface: metadata, authorize and token. `bearerAuth` is middleware that validates bearer tokens against the developer's verifier. `proxyProvider` forwards auth to an upstream IdP (identity provider). The auth reference of Anthropic's `build-mcp-server` skill tells anyone wiring auth from scratch to check these first rather than hand-roll it.